A turn that stops early can be continued by the Go client. From version 2.27.0 of the Anthropic Go SDK (anthropic-sdk-go), dated 2026-12-22, threads and tool runners resumed stopped turns. For the client itself, the release supplied two helpers that carry such a turn on, named `betaresumption.WithResumes` and `ResumeIf`.